**How Claude stages a campaign in HubSpot with social-content-engine**

These are the steps that the social-content-engine skill in Anthropic's Small Business plugin gives Claude for accounts on HubSpot Marketing Hub Professional or higher. Requests go to `https://api.hubapi.com` and authenticate with a Bearer token, either from OAuth 2.0 or from a private app.

1. Create the campaign and keep the `id` from the response, since every post will refer to it. The currency comes from the Business context block.

```
POST /marketing/v3/campaigns
{
  "name": "Summer Sale 2026 — Social",
  "startDate": "2026-06-01",
  "endDate":   "2026-06-30",
  "currencyCode": "<Currency from the Business context block, e.g. AUD>",
  "utm": {
    "source": "social",
    "medium": "owned",
    "campaign": "summer-sale-2026"
  }
}
```

2. List the connected accounts with `GET /marketing/v3/social/channels`. Match on `type` (`INSTAGRAM`, `FACEBOOK`, `TWITTER` or `LINKEDIN`) and take the `id` field. That HubSpot Social account ID, not the platform's name, is the `channelId`.

3. Make one call for each row of the content calendar. Caption text in `content.body` is limited to 2,000 characters, the attachment needs a public URL such as a Canva export URL, and `status` is always `"SCHEDULED"`, never `"PUBLISHED"`.

```
POST /marketing/v3/social/posts
{
  "campaignId": "<campaign_id>",
  "channelId":  "<hubspot_channel_id>",
  "content": {
    "body": "<approved caption text>"
  },
  "scheduledAt": "2026-06-03T10:00:00Z",
  "attachments": [
    {
      "url": "<canva_export_png_url>"
    }
  ],
  "status": "SCHEDULED"
}
```

4. Once every post is staged, read the queue back with `GET /marketing/v3/social/posts?status=SCHEDULED&campaignId=<campaign_id>`. Show the owner a table with the date, channel, first 60 characters of the caption and status, and supply the link `https://app.hubspot.com/content/{portalId}/social/campaigns/{campaign_id}`. Close by telling the owner that the posts will publish automatically and can be cancelled or edited in HubSpot before the send time.